**`context_usage` and the `SDKContextUsage` type**

`context_usage` is a structured payload carried by `/context` result messages in the Claude Agent SDK for TypeScript. Version 0.3.232 added it together with a new type, `SDKContextUsage`. The payload lets a consumer render the context-usage card directly from data, so there is no need to parse the markdown table. A later release, 0.3.352, added an `id` to each category in this structured usage.